**Checking memory details against transcript excerpts**

To check the details of a remembered conversation, a Claude user can consult supporting transcript excerpts that accompany a memory search. What can be searched is the user's own memories along with those explicitly shared with them. This is a feature of Areta, the Claude marketplace plugin whose listing says it turns conversations captured with a wearable into memories.